**The Instrument Data to Allotrope skill for Claude**

A laboratory rarely gets its data in one shape. Cell counters, plate readers and spectrophotometers produce disparate outputs, and those raw files arrive as CSV, Excel, TXT and other formats. The Instrument Data to Allotrope skill, whose identifier is `instrument-data-to-allotrope`, lets Claude turn these raw instrument files into a consistent, standardized form.

The skill offers two outputs. One is JSON in the Allotrope Simple Model format, abbreviated ASM. The other is a flattened 2D CSV. Both exist for the same reason: standardized data is easier to integrate with a LIMS (laboratory information management system), an ELN (electronic lab notebook) or a data lake.

During a conversion, the skill detects the instrument type automatically. When applicable, it then parses the file with allotropy, a library authored by Benchling. The qualifier matters, because allotropy is used where it applies and is not promised for every file.

The intended users are lab scientists, data managers and informatics teams who work with laboratory instruments. What they share is a need to bring varied instrument outputs into one format without writing code from scratch. The standardized results are meant to serve three kinds of work: downstream analysis, regulatory submissions, and integration with enterprise data systems.